**Q: Inherited a service that calls Claude with `Converse`. A ticket mentions `bedrock-mantle`. Is that what we're on?**

No, `Converse` puts you on the other offering. Amazon Bedrock has two, and their names differ by one word:

- **Claude on Amazon Bedrock (`bedrock-runtime`)** covers the `InvokeModel` and `Converse` APIs, along with SDK clients such as `AnthropicBedrock`.
- **Claude in Amazon Bedrock (`bedrock-mantle`)** covers the Messages API at `/anthropic/v1/messages`.

Your inherited service therefore belongs to `bedrock-runtime`, and `bedrock-mantle` would be relevant to code that targets `/anthropic/v1/messages`. With either one, code authenticates using the cloud platform's own credentials.